`ZoomVideoSDKSessionContext` holds the details that `joinSession()` needs in the Zoom plugin's Video SDK Linux session-join example (anthropics/knowledge-work-plugins). The name, password, user name and JWT come from the command line, and the JWT goes into the field called `token`. The example also sets a 40-minute idle timeout and enables `autoLoadMutliStream`, whose name is spelled "Mutli".

```cpp
ZoomVideoSDKSessionContext session_context;
session_context.sessionName = sessionName;
session_context.sessionPassword = sessionPassword;
session_context.userName = userName;
session_context.token = jwtToken;
session_context.sessionIdleTimeoutMins = 40;
session_context.autoLoadMutliStream = true;
```